A workspace API key for the Claude API *is* a credential. An Anthropic service account (`svac_...`) is something else: a named, non-human identity that *has* credentials, such as a service account key or a federated token from Workload Identity Federation. The distinction matters for auditing. Each workload authenticates as a named service account, so it becomes easier to work out which workloads acted as which service account.